**Giving Claude Opus 5.6 the tools of a stdio server (Python)**

To put the tools of a stdio-based Model Context Protocol (MCP) server in front of `claude-opus-5-6`, a Python program creates an async Anthropic client and opens two nested contexts, one for the stdio transport and one for the session. It then initializes the session, fetches the tool list, converts each tool and waits on the tool runner.

```python
from anthropic.lib.tools.mcp import async_mcp_tool
from mcp import ClientSession
from mcp.client.stdio import StdioServerParameters, stdio_client

client = AsyncAnthropic()


async def main() -> None:
    async with stdio_client(StdioServerParameters(command="mcp-server")) as (read, write):
        async with ClientSession(read, write) as mcp_client:
            await mcp_client.initialize()
            tools_result = await mcp_client.list_tools()
            runner = client.beta.messages.tool_runner(
                model="claude-opus-5-6",
                max_tokens=1024,
                messages=[{"role": "user", "content": "Describe each of your tools."}],
                tools=[async_mcp_tool(tool, mcp_client) for tool in tools_result.tools],
            )
            final_message = await runner.until_done()
            print(final_message)


asyncio.run(main())
```

The two contexts are `stdio_client` and `ClientSession`.